When only an Owner's account in Claude Enterprise could be compromised, the question is which MCP tunnels carry an unknown certificate or token, since only those get archived. Secure the account first, and then go through all active tunnels. The procedure that does this is called **Check each tunnel**, and you enter it from a step of the compromise response, such as archiving, that sends you there.